# Spot the Errors: A Java Deployment for Claude on Google Cloud

This setup is meant to call Claude Models on Google Cloud (Google managed) with the Anthropic Java SDK, using its most verbose described logging. It contains three mistakes.

```kotlin
implementation("com.anthropic:anthropic-java:3.27.0")
implementation("com.anthropic:anthropic-java-google-cloud:3.27.0")
```

```bash
export ANTHROPIC_GOOGLE_CLOUD_PROJECT=my-project
export ANTHROPIC_LOG=info
```

```java
AnthropicClient client = AnthropicOkHttpClient.builder()
    .backend(VertexBackend.fromEnv())
    .build();
```

**Mistake 1: the artifact.** `VertexBackend` is the right class for the Google managed offering, but it ships in `com.anthropic:anthropic-java-vertex`. The `anthropic-java-google-cloud` artifact is for the Anthropic managed offering, whose backend is in beta. The `com.anthropic` group has three more platform artifacts, none for Google: `anthropic-java-bedrock` for Amazon Bedrock, `anthropic-java-aws` for Claude Platform on AWS (beta) and `anthropic-java-foundry` for Microsoft Foundry.

**Mistake 2: the variables.** `VertexBackend.fromEnv()` reads `ANTHROPIC_VERTEX_PROJECT_ID` and `CLOUD_ML_REGION` and uses Application Default Credentials. The variable exported above is an input to `GoogleCloudBackend.fromEnv()`, which also reads `ANTHROPIC_GOOGLE_CLOUD_WORKSPACE_ID` and Google Application Default Credentials. That beta backend serves the Anthropic managed offering, which is not the target here.

**Mistake 3: the log level.** Setting `ANTHROPIC_LOG` to `info` does turn logging on, but the more verbose output comes from `debug`.

The Java code stays as it is. The corrected build and shell lines, with placeholder values, are:

```kotlin
implementation("com.anthropic:anthropic-java:3.27.0")
implementation("com.anthropic:anthropic-java-vertex:3.27.0")
```

```bash
export ANTHROPIC_VERTEX_PROJECT_ID=my-project
export CLOUD_ML_REGION=my-region
export ANTHROPIC_LOG=debug
```